**Q: Can someone show the skeleton of a safe write tool in the MCP Python SDK? I learn faster from code.**

Here is `book_room` for an example room booking API, with the API call left out. `mcp` is the `MCPServer`, and `httpx2` is an HTTP library that comes with the SDK.

```python
@mcp.tool(
    annotations=ToolAnnotations(
        read_only_hint=False, destructive_hint=False
    ),
)
async def book_room(room_id: int, day: date, hour: int) -> dict[str, Any]:
    """Book a room for one hour. Use an id from find_available_rooms."""
    try:
        response = ...  # use await api.post() to send the booking
    except httpx2.RequestError:  # the API didn't reply
        response = None

    if response is None or response.status_code >= 500:
        raise ToolError(
            "The booking may or may not have gone through. "
            "Do not retry or book another room. Ask the person to check."
        )
    ...  # check for other errors, then report that the room is booked
```

The annotations say the tool changes data but only adds to it. The `except` branch sets `response = None` when no reply arrives. A missing reply or a status of 500 or higher raises `ToolError`, which marks the result as failed and tells Claude not to retry.